**Worked case: TAMKO's Columbus polyester mat line**

This case follows the account that TAMKO Chairman and CEO David Humphreys gave Anthropic.

**Problem.** Roofing manufacturer TAMKO Building Products makes polyester reinforcing mat for its high-end shingles in Columbus, Kansas, by melting pellets, extruding thousands of fine filaments and laying them into a sheet. Each filament break stops the line. Restarts reached as many as 130 a day in the winter of 2023 to 2024, which Humphreys called the most persistent problem in the plant's history.

**Inputs.** The team handed AI years of process data, engineering drawings, equipment models and operating manuals. Many of these were in Italian, since an Italian company built the plant.

**Question.** TAMKO had always found one problem, fixed it and moved on. This time the team asked for the best settings for the whole line and what it was missing.

**Findings.** AI revealed that extrusion pressure, which TAMKO had been watching, was really an analog for polyester characteristics and other key factors. Later, Claude found that a pump TAMKO already owned could serve as a real-time gauge of polyester viscosity, giving about an hour of warning before a break.

**Action.** TAMKO's people optimized production settings, installed new equipment and added automated controls. In Humphreys's words, "Our people made the changes. AI did the heavy lifting of figuring out what to change."

**Result.** TAMKO reported restarts down 95%, to about one for every 1.2 million square feet of mat, with the line at 95 percent uptime and running faster than before. Because capacity had been running short, TAMKO had planned another plant. It no longer needed one, which avoided about $60 million of capital.